**Where agent tool credentials live, and how changes are audited**

Credentials that agents need for reaching external tools can be kept in a workspace-scoped container on the Claude API platform called a vault. The credentials share the container's fate: they are archived with an archived vault and deleted with a permanently deleted one. In the compliance feed (`GET /v1/compliance/activities`), adding, editing, archiving or permanently deleting a credential yields `platform_vault_credential_created`, `platform_vault_credential_updated`, `platform_vault_credential_archived` or `platform_vault_credential_deleted`. For the vault itself, the corresponding types are `platform_vault_created`, `platform_vault_updated`, `platform_vault_archived` and `platform_vault_deleted`.